How does a developer comparing prompts for a Claude-powered product-review tagger know which model answered? His runner labels every result by copying the model name out of the config file, and he has always considered that proof.

The config records what was requested, not what served the request. The `/claude-api hillclimb` workflow, which improves a Claude app through rounds against a fixed eval, calls for a direct check before round 1: run one smoke case, a single quick trial, and read the `model` field from the response. Silent server-side substitution invalidates every comparison, since a score difference could no longer be credited to the prompt change.

`runner-scaffold.mjs` asserts this served-`model` check by default. His runner is user-supplied, so it needs the check applied to it. Each eval run must also capture `model` for every case.